To create or edit a visual with Claude, a user can work from any conversation, from Claude Code, or from the Artifacts tab, and none of the design features are left behind: on-canvas editing and the rest are available in each. The product that works this way is Anthropic's Claude Design. One more place, Claude Tag, is described by Anthropic as "coming soon."